Ingrid maintains the network proxy at a game studio. Months ago she wrote patterns that recognize the access token used by the team's coding machines, both to handle it in proxy rules and to blank it out of logs. She wants to know whether those patterns still hold after an upgrade.

They need a revision. In Claude Code 2.1.332, the self-hosted runner's `CLAUDE_CODE_OAUTH_TOKEN` changed: its prefix can now end in `oat02-` as well as `oat01-`. A pattern that matches only `oat01-` will miss a token whose prefix ends in `oat02-`.

Anthropic's changelog gives two pieces of advice. First, update any proxy rules and log scrubbers (tools that strip secrets out of logs) that match `oat01-`. Second, mask the whole value. Ingrid extends her patterns to cover both prefix endings and makes her scrubber blank the entire token.